**Q: I've been an investigator for years and I want evidence, not just a score. What does a provider packet from the Claude for Healthcare fraud-detection skill include?**

The skill writes referral packets per provider, as `packet-<npi>.html` plus an `.xlsx` file, where NPI is the National Provider Identifier. A packet contains:

- exposure dollars
- a scheme narrative
- the exact NCCI, PFS, LEIE or LCD reference row that triggered each finding
- the implicated claim lines
- the adjudicator's reasoning
- a verbatim policy excerpt, taken from MLN1783722, the NCCI Policy Manual, or the governing LCD or state-manual paragraph

The packets describe indicators consistent with a scheme and are meant for special investigations unit review only.